**Q: Prompt caching doesn't seem to do anything in my Claude API agent loop. Where do I even start looking?**

Read the loop code and check two things. First, see whether a cache breakpoint is set at all. Second, look for anything that edits, trims or reorders content between calls: earlier messages, `system` or `tools`. Code that drops old turns, rewrites the system prompt or shuffles the tool list all counts.

`/claude-api latency-optimize` performs this same review when you tell it caching isn't working. If nothing alters the earlier content, it says so. If something does, it tells you where and offers `/claude-api preserved-thinking-migration`. To confirm that caching works, check your code or logs for evidence such as cache reads above zero.